**One fingerprint command, two MCP tunnel tasks**

This OpenSSL 3 command outputs the SHA-256 fingerprint of a certificate authority (CA) certificate:

```bash
openssl x509 -in ca.crt -noout -fingerprint -sha256 | cut -d= -f2 | tr -d : | tr A-F a-f
```

Run it in the directory that holds `ca.crt`. On a Claude Enterprise MCP tunnel with your own certificates it is used unchanged in two places: when you add the CA to the tunnel, and when you confirm that the CA is active before deploying a server certificate.